Marcus, the lone backend developer at a small booking startup, has a Sentry token ready and wants Claude to fetch errors for his team's threads. A colleague suggests writing Claude a cheat sheet on how to make requests to Sentry, and Marcus is about to start typing one.

There is a ready-made piece for this job. Claude Tag's Sentry connector gives Claude a credential for Sentry's HTTP API, and it should be paired with the Sentry plugin from Anthropic's plugin marketplace so that Claude knows how to call that API. The connector supplies access, and the plugin supplies the know-how.

When Marcus adds the connector in **Organization settings > Claude Tag > Claude's connectors**, the connect form may offer to include the Sentry plugin, and he should leave that box selected. Otherwise, he adds the plugin on the **Skills and plugins** tab.